**Adding a folder to a project for Chat (Claude Desktop on 3P)**

Adding a folder to a project in Claude Desktop is the step that makes it readable in Chat on third-party (3P) deployments. The user adds the folder to the project and then starts a new conversation, where Claude can list and read its files. Two kinds of folder need to be added to the project again: one that an import put on the project, and one that was on the project before Chat could read folders.